**Gateway mistakes that used to match no one or grant admin access**

Some configuration errors in the Claude apps gateway once passed silently, either matching nobody or handing out admin access. Claude Code 2.1.232, released August 13, 2026, turned them into boot failures. If the gateway refuses to start, two things to check are empty entries in `managed.policies[].match.groups` or `admin.admin_groups`, and an `email_domain` value that is empty or holds a comma, whitespace or an `@`.